**Meeting prep materials from Claude**

Claude can create preparation materials for a meeting by searching email threads, SharePoint documents and OneDrive files, which it reaches through the Microsoft 365 connector. It gathers the relevant background from those places so the user does not have to hunt through each system. For a board meeting, a user might request a one-page brief with four parts: the decisions the board expects, questions raised in advance, key numbers needed, and topics requiring more input.